**I'm building a model dropdown with a "fast" toggle. We call the Claude API directly through the Messages API. Should the toggle be enabled for Opus 5, 5.5 and 5.6?**

Leave it off for Claude Opus 5.6, which is not one of the Claude API's fast mode models. Fast mode is the premium-priced setting, `speed: "fast"`, that delivers up to 2.5x higher output tokens per second. For the Messages API, the Claude API lists four models:

| Model | Status |
| --- | --- |
| Claude Fable 5.2 | Available |
| Claude Mythos 5.2 | Available |
| Claude Opus 5.5 | Available |
| Claude Opus 5 | Research preview |

Claude Opus 5.5 can have the toggle. Claude Opus 5 has two prerequisites: access arranged through your account manager, and the `fast-mode-2026-02-01` beta header on its Messages API requests.